**Q: My understanding is that any failing eval in a Claude application comes down to a bad prompt. So if a test fails, I fix the prompt, right?**

That holds for only some failures. Prompt engineering for Claude is aimed at success criteria that are controllable through the prompt, and not every success criterion or failing eval (an evaluation that tests results against your criteria) is best solved that way. Latency and cost are examples: choosing a different model can sometimes improve them more easily than rewording can. When an eval fails, first ask whether the prompt actually controls the thing being measured. If it does, work on the prompt, and if it doesn't, look for another fix.